**I direct short films and I'm tired of hopping between one tool for stills and another for video. Does Higgsfield keep that in a single place, or would I still be juggling apps?**

According to its Claude Marketplace listing, Higgsfield keeps that work together. Higgsfield AI is an AI creative production platform, and the listing says you can turn an idea into a film or campaign in one place, generating and refining the visuals as you go. Both video and image creation happen in one workspace, using what the listing calls "leading generative models." Filmmakers are one of the audiences the platform names, along with marketing teams and agencies.